**Okta custom authorization server with a Claude apps gateway**

An Okta custom authorization server has an issuer such as `https://example.okta.com/oauth2/default`, in contrast to the org authorization server at an address like `https://example.okta.com`. When a Claude apps gateway, which Claude Code users sign in to, relies on a custom authorization server, configure that server to return `email` in the id_token. Returning `groups` there as well is optional.